An API key, a custom header and a debug log are different settings, yet the Anthropic Go SDK accepts them all in one form. You call a small function, it returns a closure, and that closure changes the `RequestConfig` that it is applied to. The same kind of value can be passed when the client is built or appended to a single call. The closure's type is `RequestOption`, and the functions that produce it live in `github.com/anthropics/anthropic-sdk-go/v2/option`.

```go
client := anthropic.NewClient(
	option.WithAPIKey("my-anthropic-api-key"),
	option.WithHeader("X-Some-Header", "custom_header_info"),
	option.WithDebugLog(nil),
)
```